**Q: Found a system prompt for Claude Sonnet 5 in the Claude Platform release notes. Which product is it actually for?**

The prompt at https://platform.claude.com/docs/en/release-notes/system-prompts/claude-sonnet-5 is the one Claude Sonnet 5 uses on claude.ai and in the Claude apps. Those are the surfaces it is published for, even though the page sits among the developer docs on platform.claude.com.

It's useful when you want to see what system prompt is in place while someone chats with Claude Sonnet 5 on claude.ai or in one of the apps. For guidance on writing your own prompts for this model, the better fit is the "Prompting Claude Sonnet 5" page, which covers behavioral differences and prompting patterns specific to Claude Sonnet 5.